**Exercise: sort six variables in a Managed Agents spawn script**

*Setup.* A host runs `ant beta:worker poll --on-work ./spawn.sh` for self-hosted Claude Managed Agents (beta). That command claims work. Inside each sandbox, the image's entrypoint, `ant beta:worker run`, reads session details from environment variables, handles one session, and exits. The Bash spawn script sits between the two commands and decides what crosses over.

*Task.* For each of the six variables below, name its origin and say whether the sandbox should receive it. Cover the right-hand columns and try before reading.

| Variable | Origin | Goes into the sandbox? |
| --- | --- | --- |
| `ANTHROPIC_SESSION_ID` | Poller | Yes |
| `ANTHROPIC_WORK_ID` | Poller | Yes |
| `ANTHROPIC_ENVIRONMENT_ID` | Poller | Yes |
| `ANTHROPIC_ENVIRONMENT_KEY` | Poller | No |
| `ANTHROPIC_BASE_URL` | You, and only if set on the poller's host | Yes |
| `ANTHROPIC_WORK_SECRET` | The script, from work item JSON on stdin | Yes |

*Why one answer is no.* The worker in the sandbox authenticates with the work item's secret, so the environment key remains on the host. The agent's commands can read the worker's environment variables, and the key gives access to every session in the environment.

*Follow-up.* Write the lines that produce the right-hand column.

```bash
ANTHROPIC_WORK_SECRET="$(jq -r '.secret // empty')"
export ANTHROPIC_WORK_SECRET
exec docker run --rm \
  -e ANTHROPIC_SESSION_ID -e ANTHROPIC_WORK_ID \
  -e ANTHROPIC_ENVIRONMENT_ID -e ANTHROPIC_BASE_URL \
  -e ANTHROPIC_WORK_SECRET \
  your-image
```

A launcher other than `docker run` follows the same rule. Name these five variables individually, because forwarding the script's entire environment would carry the key along.